A community manager comes back from two weeks of leave and asks her coding agent, which is connected to her team's Slack workspace, what people have been saying about a planned meetup. The agent has to look through Slack before it can answer.

The slack-search skill covers this case. It belongs to the partner-built Slack plugin in the GitHub repository anthropics/knowledge-work-plugins and gives "Guidance for effectively searching Slack to find messages, files, channels, and people". The skill is meant to apply whenever information has to be found in Slack. That includes a user asking to locate messages, conversations, files or people, and it includes gathering context before answering a question about what's happening in Slack. The manager's request is the second kind: she never asked for a search, but her question depends on one.